**One channel, two field names**

A parser that extracts the Slack channel or workspace from Claude Tag's Activity Feed events has to check the event type first, because the `cagt_` agent ID moves between fields. Setup, setting change and removal events (`ccr_agent_created`, `ccr_agent_updated`, `ccr_agent_deleted`) use `agent_id`. Bundle attach and detach events (`ccr_agent_proxy_profile_bound`, `ccr_agent_proxy_profile_unbound`) use `scope_id`. Only Claude Enterprise organizations can use the beta Claude Tag API.